Take a browser driver that serves three members, or browser operations, and subclass it to add tracing. Claude is now offered every member that's on by default, including those the driver can't serve. The cause, in the beta browser toolset of the Anthropic Python and TypeScript SDKs, is the subclass overriding `execute`, which leads the SDK to treat every member as implemented. The fix is to turn the unservable members off through `configs` before use.